**Q: I hop between several Google Cloud projects. How do I point gcloud at the right one for Claude and see which is active?**

Setting the project is the first access step for Claude Models on Google Cloud (Anthropic managed). Replace `my-project-id` with your project ID:

```bash
gcloud config set project my-project-id
```

To see the project that gcloud is using, run:

```bash
gcloud config get-value project
```

One caution for anyone who switches often: the Python SDK client `AnthropicGoogleCloud` reads its project ID from the environment variable `ANTHROPIC_GOOGLE_CLOUD_PROJECT`, and the project set in gcloud can be a different one. Check that variable to confirm where your Python requests go.